A speechwriting tool offers a model dropdown, and its developer wants to list only Claude Opus and Sonnet versions whose usage can be charged to a client's organization. That charging comes from Linked billing, in beta on the Claude API: customers link their organizations to an app, and Anthropic charges them for requests billed to them.

Supported Opus models:
- `claude-opus-5-6`
- `claude-opus-5-5`
- `claude-opus-5`
- `claude-opus-4-8`
- `claude-opus-4-7`
- `claude-opus-4-6`
- `claude-opus-4-5-20251101`

Supported Sonnet models:
- `claude-sonnet-5-6`
- `claude-sonnet-5-5`
- `claude-sonnet-5`
- `claude-sonnet-4-6`

The dropdown's Opus and Sonnet entries can use these identifiers. Requests that send `billing_policy` also need the beta header `user-profiles-billing-2026-10-01`.